A game developer, Yuki, has Claude delegate an asset build to a helper agent from a script. The build takes about four minutes, but the script reports success before the build is done.

In a `claude -p` run of Claude Code, a subagent's long command moves to the background when it reaches its timeout, and the run can then exit with code 0 before the command finishes. The remedy is to raise the default timeout above the command's run time with `BASH_DEFAULT_TIMEOUT_MS`, in milliseconds. Five minutes covers Yuki's build:

```bash
BASH_DEFAULT_TIMEOUT_MS=300000 claude -p "<prompt>"
```

If a background subagent's command takes more than 10 minutes, the timeout alone isn't enough. She must also raise the 10-minute cap on background work with `CLAUDE_CODE_PRINT_BG_WAIT_CEILING_MS`.